**I built an artifact in Claude Cowork in July 2026 and need to update it. I assumed I could just open it and edit it, but that isn't working. What do I do?**

Because it was made in Claude Cowork before August 19, 2026, it's a live artifact, and live artifacts can't be edited in place. The way to change it is to republish it:

1. Open the live artifact and click "Share."
2. Choose to republish it as a new artifact.

After that, you can edit it like any other Claude artifact. If you have the new Claude experience that combines chat and Cowork (your message box has no "Chat" and "Cowork" options), the steps may look a little different.